**Which compaction hook gives me the summary, and can I see whether compaction was manual or automatic?**

The summary comes with `PostCompact`. In the TypeScript Agent SDK, `PostCompactHookInput` includes a `compact_summary` string, which `PreCompactHookInput` lacks. What the `PreCompact` input has instead is `custom_instructions`, typed as a string or `null`, so handle the `null` case. Your second question has the same answer for both hooks: each input carries a `trigger` field set to `"manual"` or `"auto"`.

```typescript
function onCompact(input: PreCompactHookInput | PostCompactHookInput) {
  if (input.hook_event_name === "PreCompact") {
    console.log(input.trigger, input.custom_instructions);
  } else {
    console.log(input.trigger, input.compact_summary);
  }
}
```